**Our Slack channel is well under its own Claude Tag limit, yet Claude declined the task. Why?**

Check the organization-wide limit. Claude Tag channel spend counts toward two limits at once: the monthly organization-wide limit and the channel's own. Claude Tag declines new work in a channel when either one is reached, so a channel with plenty of room left still stops once the organization hits its ceiling. Both limits appear on the Usage page.

Work in group direct messages counts the same way, with your default limit for channels applying to each group DM.

If the reply names a short wait, the cause is a separate throughput limit, and raising a spend limit won't clear it.